**Case study: a founder prepares to automate access for a first set of hires**

Lena built a prototype with an individual Claude Console account and was about to add four engineers. She wanted onboarding and offboarding scripted through the Claude Admin API.

Her first attempt stopped early: an individual Console account can't create an Admin API key. The prerequisite is an organization, which she could set up at `platform.claude.com/settings/organization`, the Organization settings page of the Claude Console.

Before doing so, she checked whether Claude Platform on AWS would suit the same scripts. That platform makes only five Admin API endpoint groups available: workspaces, external keys, telemetry destinations, compliance settings, and the beta Usage and Cost Analytics endpoints. Her scripts needed member, invite and API key endpoints, and none of those appear among the five. She set up the Console organization.

One engineer suggested managing an IP allowlist by API and assumed it required Claude Enterprise. The IP allowlist endpoints are open to Claude Console organizations as well as Enterprise ones. They are in beta, and Lena recorded that in her project notes.

A hire later declined, leaving a pending invite. Lena deleted it with the Python SDK and checked the result:

```python
import anthropic

client = anthropic.Anthropic()
deleted_invite = client.organization.invites.delete("invite_015gWxHNr6h6TdRPZTmuCGnn")
print(f"id: {deleted_invite.id}")
```

The check matters because a failed request to remove access leaves the access in place, so each one needs confirming. She then added recurring calendar items to audit member roles and permissions, clear out unneeded pending invites, and archive workspaces that no one was using.